**Q: There's a "Security default" row in my Claude Code plugin list. I figured I could disable it like any other built-in, but can I?**

No, a user can't turn this one off. The row belongs to `cc-plugin-sec-default`, a built-in mod that guards what your organization manages from the mods (in-process plugins) a user installs. An administrator sets the order in managed settings.

The guard only applies in sessions where it loads. On Claude Code v2.1.333 or later, start a local terminal session and search the **Built-in** tab in `/plugin`: a check mark on **Security default** means it's loaded, while a missing row or `off by your organization` means it isn't. With the guard loaded, by default a user's mod can't approve tool calls that `deny` or `ask` rules or `PreToolUse` hooks would stop.